**A missing `auto mode server check` line**

The `auto mode server check` line tells the operator of a Claude Code self-hosted runner whether auto mode's server-side review reached a session. If the log has no such line for the test session, the test is inconclusive. Four places can hold the cause: the session, your proxy or gateway, your wrapper script, and the runner's warnings. Self-hosted environments are in public beta on Team and Enterprise plans. The check requires v2.1.341 or later on the runner and in the session, and the line's wording can change in any release.